**A user refreshes the page while the agent is writing, and my backend opens a new Managed Agents stream. Will the word-by-word rendering resume where it left off?**

Not for that reply. In Claude Managed Agents, live-preview deltas (`event_delta` events) have no replay on reconnect. A connection opened after a model request has started receives no deltas for that in-flight event, even if it opts in with `event_deltas[]`.

The complete text still reaches you as a buffered event. After a drop, use the consolidation pattern: open the new stream, fetch history from `GET /v1/sessions/{id}/events`, process the history first and the stream second, and dedupe by event ID. The history fetch returns any buffered events emitted during the gap. The missed deltas themselves cannot be requested again.